A plugin can exist in a Claude Enterprise organization even though the request that uploaded it ended in a server error, and the SDK may already have repeated that failed upload without being asked. Error handling around the Plugins API call `POST /v1/organizations/plugins` should therefore split on the response. Most `5xx` statuses leave the outcome open and call for determining whether the upload was stored. One is definite: the plugin was created with incomplete registration, resending is wrong, and the same files go up as a version of `details.plugin_id`. That case is `503` `registration_pending`.